**Any shell commands for checking a Zoom App's endpoints?**

The Zoom Apps SDK 5-Minute Preflight Runbook in the partner-built Zoom plugin (anthropics/knowledge-work-plugins) gives three copy-and-paste `curl` commands. The first verifies that the app URL is reachable and returns HTML, the second that the OAuth callback URL is reachable, and the third that the backend token/config endpoint returns JSON.

```bash
curl -sS -i "$ZOOM_APP_URL"
curl -sS -i "$ZOOM_APP_CALLBACK_URL"
curl -sS -i "$ZOOM_APP_BASE_URL/api/config"
```

A passing result is HTTP 200 or 3xx with valid HTML or JSON. Generic 404 or 502 pages are not the expected result and mean the check did not pass.